Most unconnected systems are named to the advisor with an offer to connect them, but one is kept out of three places: the announcement before the data pull, any account of what was searched, and the finished prep document. Only if the advisor asks what Claude would need from them does it appear, listed as an optional source with a note on what it contributes. That system is the custodian, and the rule is part of `/pre-meeting`, the meeting prep skill in Anthropic's Claude for Financial Advisors plugin.